The Claude Code desktop app can run sessions locally or in the cloud, and that remained true after the April 2026 redesign. What the redesign changed was SSH support, which Anthropic extended to Mac alongside Linux. As a result, a user on either platform can point sessions at remote machines.